**Making Claude Code read blocks that users and projects cannot override**

Some blocks on file reads need to hold for everyone in every Claude Code session, with no way for a person's user settings or a repository's project settings to undo them. A rule such as `Read(./**/vendor/**/*)` in `permissions.deny` stops Claude from opening matching files, and the settings file that holds it decides whom it covers. For enforcement that user and project settings cannot override, place the `Read` deny rules in managed settings.